An inventory assistant for warehouses calls Claude through Amazon Bedrock (bedrock-runtime) using Converse. Its developer wants a second model to pick up answers that the first one declines, and is checking where that works.

Refusal handling with Resumable Messages (beta header `resumption-2026-10-08`) lets another model take over a refused turn when the refusal allows it. On Amazon Bedrock (bedrock-runtime), it works through InvokeModel only, so these Converse calls must move to InvokeModel first. Neither Amazon Bedrock nor Amazon Bedrock (bedrock-runtime) offers it in AWS GovCloud.

The feature is in beta on every platform that has it: the Claude API, Amazon Bedrock, Amazon Bedrock (bedrock-runtime), Claude Platform on AWS, Microsoft Foundry, and Claude Models on Google Cloud in both the Anthropic managed and Google managed forms.